**Q: Our group has different kinds of entities in several places, and I keep their filing dates in a spreadsheet. Does Claude for Legal have something that works those dates out?**

The agent for that job is the Entity Compliance Tracker, which is part of the `corporate-legal` plugin in Anthropic's Claude for Legal repository. It computes filing deadlines across jurisdictions and entity types, and it also runs health audits. You start it with a slash command:

```
/corporate-legal:entity-compliance
```

Treat the computed deadlines and audit results as drafts for attorney review. Anthropic says the plugins surface their jurisdiction assumptions and place explicit gates before anything is filed, sent or relied on, and a lawyer remains responsible for verifying the output.